A developer building a coding assistant for an internal platform team has just pointed a Claude Platform workspace at her company's Google Cloud Storage bucket. The settings saved, and she wants evidence that data is really arriving there.

Enterprise Frontier Safeguards (EFS, in beta) has a check for this. She sends test requests containing no sensitive data to the workspace, then watches the bucket selected under **Sealed Safety Data storage**. Sealed Safety Data is the prompts, responses and model reasoning, encrypted in Anthropic's format. After the bucket selection takes effect, new objects show up under one of two prefixes:

```
slab/
safeguards-data/slab/
```

Her team can't read these objects, even in its own bucket, so their arrival is the signal. Real traffic waits until 10 minutes after the first one. If another workspace already sends data to the bucket, new objects prove nothing, and she asks the Anthropic account team.